Earlier-turn thinking blocks, the reasoning Claude produced on previous turns of a Claude API conversation, are billed as input tokens for as long as they stay in the context. Each one is counted at the length of the full thinking, even if only a shorter summary was returned. Whether a block stays depends on the model. A block that the API strips or drops is not charged.